Two things happen when a restaurant-ordering voice agent decides its history is too long: it starts a background summary, and it immediately deletes old tool outputs to lighten the next turn. The first step is sound. The second breaks the pattern that on-demand compaction (Claude API beta `compact-2026-09-04`) depends on.

While the request with `"compaction": {"type": "summarize"}` is in flight, the agent goes on serving the caller with the full conversation history. New turns are appended as usual, and nothing already sent may be edited, trimmed or rewritten.

The history shrinks only after the `compaction` block arrives. On the first request after that, the agent drops exactly the messages it sent for compaction from the front and places the block first. Everything appended in the meantime stays, thinking included, and keeps verifying.